Base44 Superagents were public as of July 2026 and run workflows around the apps that people build on Base44, the vibe-coding platform. They fit a goal the Base44 team held at that time, reported in Anthropic's customer story: turning Base44 from a tool that builds apps into one that also helps people manage and grow what they've built.